**An error in one language, `us-east-1` in the other**

Consider a container with no region configured anywhere. A Python service that calls Claude on Amazon Bedrock fails there with `ValueError`, after checking `AWS_REGION` / `AWS_DEFAULT_REGION` and then the boto3 session or AWS profile, `~/.aws/config` included. A TypeScript service in that container finds no `AWS_REGION` and defaults to `us-east-1`. Adding a region to `~/.aws/config` fixes the Python case only, because the TypeScript SDK never takes its region from that file. Both behaviors belong to the `AnthropicBedrock` client when `aws_region` (Python) or `awsRegion` (TypeScript) is left out.